**Should pinning `anthropic-version` by hand be part of my standard client setup in Python? It seems like the careful thing to do.**

Usually it shouldn't be. The Anthropic Python SDK automatically sends the `anthropic-version` header, set to the API version for that major version of the SDK. Overriding default headers might result in incorrect types and other unexpected or undefined behavior in the SDK. If you do need a different value, there is a client-wide route and a per-request route:

```python
client = Anthropic(
    default_headers={"anthropic-version": "My-Custom-Value"},
)

client.messages.with_raw_response.create(
    max_tokens=1024,
    messages=[{"role": "user", "content": "Hello, Claude"}],
    model="claude-opus-5-6",
    extra_headers={"anthropic-version": "My-Custom-Value"},
)
```

`default_headers` applies to all requests on the client, and `extra_headers` applies to that one call.